Helen administers the AWS account at an engineering consultancy. Staff have complained about a few websites that publish unreliable technical figures, and she wants those sites kept out of Claude's web lookups for everyone, without each colleague having to remember to exclude them.

The AWS Web Search plugin in the Claude marketplace supports this with a domain blocklist, a list of web domains to block. Searches made with the plugin run through an AgentCore Gateway in the organization's own AWS account, and administrators can set the blocklist on that gateway. According to the plugin's listing, the blocklist "applies to every search." Helen, as administrator, sets the unwanted domains on the gateway, and the list then covers each search that her colleagues' requests send through it.